Wording from a session may show up inside a search query or inside a URL that an agent fetches. For self-hosted Claude Managed Agents, that means the text can reach the search service used by the inference provider as well as the websites being read. This warning applies whenever the web tools, `web_search` and `web_fetch`, are turned on; they are off by default.